**The Box connector's twenty tools, compared by group**

Claude's marketplace listing for the Box connector names twenty tools. Sorting them by what their names refer to makes the set easier to hold in mind.

| Group | Tools |
|---|---|
| Search and folder listing | `search_files_keyword`, `search_files_metadata`, `search_folders_by_name`, `list_folder_content_by_folder_id` |
| AI question answering | `ai_qa_single_file`, `ai_qa_multi_file`, `ai_qa_hub` |
| AI extraction | `ai_extract_freeform`, `ai_extract_structured` |
| Files and folders | `get_file_content`, `get_file_details`, `get_folder_details`, `upload_file`, `upload_file_version`, `create_folder` |
| Hubs | `list_hubs`, `get_hub_details`, `get_hub_items` |
| Other | `list_tasks`, `who_am_i` |

Several contrasts show in the names. File search comes in two variants, keyword and metadata, while folder search is by name. The folder listing tool refers to a folder ID instead of a name.

Five tools share the `ai_` prefix. The question-answering trio differs by scope: a single file, multiple files or a hub. The extraction pair differs by style, freeform versus structured.

Files have both a content tool and a details tool, whereas folders have `get_folder_details` plus the listing tool for their contents. Uploading is split between `upload_file` and `upload_file_version`.

Box hubs appear in four names altogether. Three of them list hubs or get a hub's details and items, and `ai_qa_hub` is the fourth. Both `list_tasks` and `who_am_i` stand apart from the file, folder and hub groups.